The secret and the private key for a garden-supply shop's link between Claude and its order tools sit in a shared team folder, unchanged since the day they were created. A new developer wonders whether they ever need replacing.

They do. For MCP tunnels on Claude Platform, a research preview feature that connects Claude to MCP (Model Context Protocol) servers, two credentials should be rotated: the server certificate and the tunnel token. Rotate both on a regular schedule, and rotate them immediately whenever compromise is suspected, without waiting for the next scheduled date. Storage matters as well. Private keys and tunnel tokens should be protected at rest under the same secrets-management practices the organization applies elsewhere. For this shop, that means moving them out of the shared folder and putting the rotation dates on the team calendar.